**Reading a tool's structured output (TypeScript Agent SDK)**

A `tool_result` block contains the text a tool call returned to the model, but an app often wants the tool's output as an object. The TypeScript Agent SDK supplies that object on the same user message. Different tools return different shapes, so the SDK gives it no fixed type: look at the tool name in the matching `tool_use` block to learn which shape to expect. The field is `tool_use_result` on `SDKUserMessage`, typed `unknown`.

```typescript
function structuredOutput(message: SDKUserMessage): unknown {
  return message.tool_use_result;
}
```